Marcus leads a support engineering team and is reviewing a design for a Zoom Team Chat bot. Agents will type a command followed by extra words, and the draft assumes that those words get split into arguments on the client before they reach the team's backend. He wants to know where that work belongs.

According to the team-chat skill in the partner-built Zoom plugin, part of Anthropic's knowledge-work-plugins repository, it belongs on the server. Among its pitfalls for Chatbot API slash commands, the skill says not to rely on client-side parsing and to parse on your own server.

This fits the flow that the skill describes. When a user runs the command, the app's webhook receives `bot_notification` (or equivalent) with the command text, so the server has what it needs. Marcus asks for a revision in which the webhook handler parses the arguments and responds with a message card.